**Porting from the Messages API to Managed Agents: does my refusal check carry over?**

Today I look at `message_delta` to see if a safety classifier stopped Claude's response. I'd love to reuse that code unchanged.

**Answer:** You'll need a second check, because the two products report a streaming refusal differently. With the Claude Messages API, the stream finishes with `stop_reason` set to `"refusal"`, and the `message_delta` event carries `stop_details`, which holds `category` and `explanation`.

Claude Managed Agents (beta) reports at the level of the session instead. The refused turn ends, the session goes idle, and its stream delivers a `session.status_idle` event. On that event, treat the turn as refused when `stop_details.type` or `stop_reason.type` is `"refusal"`.